**Seeing a preserved-thinking test fail before trusting it**

A test for invalidated thinking blocks is trustworthy once it has been seen to fail. With a Claude API model that has preserved thinking, for example `claude-sonnet-5-5`, drive a conversation with your real integration, use prompts that produce thinking, then break the history on purpose. You want all the resulting bad blocks reported together rather than a halt at the earliest one. The setting that gives this is `thinking.block_binding.prefix_mismatch_behavior` with the value `"drop_block"`, sent with `thinking.type` as `"adaptive"` and the `thinking-binding-controls-2026-08-01` beta header. Dropped blocks then appear in the response's `input_transformations` array.